**An error handler that forgets what it removed**

Picture a Claude API client whose retry path deletes `thinking` blocks, resends, and writes nothing down. Later requests have no way to reproduce that removal exactly, and the set of replayed blocks can stop matching the chain that preserved thinking verifies. A removal that cannot be avoided should follow a fixed rule and be saved with the conversation, so every replay applies it the same way. The unrecorded version, known as strip-and-retry, is one of the leads to check for `predecessor_missing` and `predecessor_reordered`.